Expense categorization is a non-promptable offering among Claude Platform's examples: the end customer submits a transaction and gets back a category from the developer's list. Product descriptions share the classification, since end customers browse a catalog and see descriptions written from the developer's product data. The reason given for both is fixed output. Claude Platform decides between promptable and non-promptable by what the end customers of an offering can do.